Which identifiers should he ask the Azure administrator for? That is Yusuf's question as he sets up a Claude assistant for the GitHub repositories of a bicycle manufacturer that works on Microsoft's cloud.

He needs three values: a client ID, a tenant ID and a subscription ID. Claude Code Action (`anthropics/claude-code-action`), the Claude Code action for GitHub PRs and issues, uses OIDC (OpenID Connect) exclusively for Microsoft Foundry. Its example workflow authenticates with `azure/login@v2`, reading the secrets `AZURE_CLIENT_ID`, `AZURE_TENANT_ID` and `AZURE_SUBSCRIPTION_ID`, before it runs the action with `use_foundry: "true"`.

```yaml
- name: Authenticate to Azure
  uses: azure/login@v2
  with:
    client-id: ${{ secrets.AZURE_CLIENT_ID }}
    tenant-id: ${{ secrets.AZURE_TENANT_ID }}
    subscription-id: ${{ secrets.AZURE_SUBSCRIPTION_ID }}
```

The rest of the example generates a GitHub App token, sets `ANTHROPIC_FOUNDRY_BASE_URL` on the action step, and grants `id-token: write`.